An artifact that Claude created in a Claude Enterprise chat may be absent from the message's `artifacts` array in the Compliance API. One cause is that it is a code artifact, whose ID starts with `cart_`; that array leaves these out. A separate endpoint returns them, with the limitation that it doesn't say which chat each one originated in. That endpoint is List code artifacts.